Every Friday, Kwame shuts down his laptop and leaves it at the office. This weekend he wants to nudge a migration task along from his phone, and his plan is to connect to the session he had open on that laptop.

That plan won't work. Remote Control, which links the Claude mobile app to a Claude Code session on a person's own computer, needs the machine on with Claude Code or the Desktop app running.

When the computer will be off, the options in the Claude app for iOS or Android are a cloud session or a project. A cloud session runs on cloud infrastructure and fits a task whose repository is on GitHub. A project, a conversation where Claude coordinates parallel threads of work, fits a stream of related work. Kwame's single migration in a GitHub repository points to a cloud session.